Under `server_tools` in the Claude Models API, two flags cover individual tools:

```
server_tools.web_search.supported
server_tools.code_execution.supported
```

Each one is `true` when the model accepts at least one version of that tool. It doesn't follow that the model accepts every version. Organization settings matter as well: a request that uses a supported tool can still fail, for instance when an administrator has disabled web search.